To keep a cheaper setup from degrading a Claude-powered app unnoticed, the developer names in advance how close its held-out eval score must stay to the incumbent configuration's score. The run happens only after that range is fixed, so the result cannot influence the threshold. A candidate landing outside the range is rejected. In an eval-driven cost-reduction search this check is the quality-band gate, the first of three that every change must pass.